Setup and later adjustment for product counsel are handled by `cold-start-interview` and `customize`. Reviewing work falls to `launch-review`, `feature-risk-assessment`, `marketing-claims-review` and the quick-answer skill `is-this-a-problem`, while `matter-workspace` manages workspaces across clients or matters. A further component, `launch-watcher`, checks daily for upcoming launches. These seven skills plus `launch-watcher` make up what is included in Product Legal, a plugin listed in the Claude marketplace.